**Our working group sponsored my MCP proposal and I built the prototype. I figured that's all the supporting material it needs to be finalized. Right?**

Not necessarily. In the Model Context Protocol (MCP) project, a protocol change goes through a Specification Enhancement Proposal (SEP), and a sponsor and a prototype are both part of that process. One more requirement applies to some proposals: a Standards Track SEP that has observable protocol behavior needs a conformance scenario to reach Final status. Check both conditions against yours. If it is Standards Track and its protocol behavior can be observed, plan for a scenario, because the prototype doesn't remove that requirement. Conformance scenarios are kept in the `modelcontextprotocol/conformance` repository on GitHub, and writing them is one of the tasks the MCP project invites contributors to take on.